# Code review: a rule for Microsoft Purview labels on uploaded files

This Python function reads `claude_file_uploaded` activities from the Claude Compliance API feed (`GET /v1/compliance/activities`). It uses `purview_sensitivity_labels`, the field that reports which Microsoft Purview sensitivity labels a file had when it was uploaded.

```python
def classify(activity):
    result = activity.get("purview_sensitivity_labels")
    if result and result["type"] == "found":
        return "labeled"
    return "unlabeled"
```

**Comment 1: `found` is not enough.** A `type` of `found` does not by itself mean that the file had a label. The rule must test the entries of `labels`.

**Comment 2: the fallback claims too much.** Only `found` with an empty `labels` means the file had no label. The field has four variants: Found, NotApplicable, Unreadable and NotChecked. It can also be null or absent when no answer was recorded, for example because Anthropic had not enabled the field for the organization at upload time. Absence does not show that the field was off, though. Any `type` the code doesn't recognize should count as an answer that is not known.

**Comment 3: watch how the result is used.** The values come from unsigned text inside the file. They are suitable for raising an alert, but they do not prove how the file is classified. They are also not encrypted with the organization's customer-managed key, if it has one.

Suggested revision, where `match_entries` is the team's own check on label entries:

```python
def classify(activity, match_entries):
    result = activity.get("purview_sensitivity_labels")
    if not result or result.get("type") != "found":
        return "undetermined"
    entries = result["labels"]
    if not entries:
        return "no_label"
    return "alert" if match_entries(entries) else "no_match"
```